# Worked example: one developer, three environments

A developer uses Claude Code 2.1.126 on a Windows laptop, on a remote server over SSH, and in iTerm2 on a Mac.

On the laptop, PowerShell 7 came from the Microsoft Store. Claude Code 2.1.126 detects that install, as it does an MSI install without PATH or a `.NET global tool` install. The developer has the PowerShell tool enabled, so Claude treats PowerShell as the primary shell instead of defaulting to Bash. Copying a 30KB selection succeeds, because the release fixed selections over 22KB not reaching the clipboard. That same change stopped clipboard writes from exposing copied content in process command-line arguments visible to EDR/SIEM security telemetry.

Over SSH, the developer signs in:

```bash
claude auth login
```

The browser callback can't reach localhost. Since 2.1.126 the command accepts the OAuth code pasted into the terminal, which also helps in WSL2 and containers.

A reviewer then asks about a GitLab merge request. The developer opens `/resume` and pastes its URL into the search box, and Claude Code finds the session that created it. That lookup dates from 2.1.122 and covers GitHub, GitHub Enterprise, GitLab and Bitbucket.

On the Mac, `/copy` fails inside tmux. Running `/terminal-setup` turns on iTerm2's "Applications in terminal may access clipboard" setting, a behavior added in 2.1.121. That release also gave `/skills` a search box that filters as the user types and made `/context` in VS Code open a native token usage dialog.